**A dashboard that shows the folder setting backwards**

Tomasz built an internal dashboard that prints "on" whenever a Claude setting change has the value true. It now reports that opening local folders was turned on, while the company's analysts complain that they just lost it.

The dashboard reads the Compliance API activity feed (`GET /v1/compliance/activities`), and the entry in question is `claude_desktop_workspace_folders_disabled` (`ClaudeDesktopWorkspaceFoldersDisabled`), found in the `updates` array of a `ClaudeOrganizationSettingsUpdated` activity. It tracks the Claude Desktop setting "Allow workspace folders", which decides whether members may open folders on their computer in the app.

The value runs opposite to the setting's label. True means "Allow workspace folders" is off, and false or null means it is on. The same reading holds for `previous_value`. Tomasz flips the value before display:

```python
folders_allowed = update.get("current_value") is not True
```